**Q: I assumed that once Claude Tag has stored a Bundle credential's secret, I never have to send it again. So why would I see `credential_auth_required`?**

Some updates need the secret again. A Bundle credential is a secret that Claude Tag adds to requests that sessions send to an outside service. In the beta Claude Tag API, the code `credential_auth_required` (HTTP 400, found in `error.details.error_code`) means that an update left the secret out while doing one of two things. Either it lets the credential match a request that it did not match before, or it changes a setting in `auth`, the object that says how the credential authenticates. Include the secret in such an update. No response ever returns the secret, so you can't read it back from Claude Tag and need your own copy.